First enablement of Anthropic's Compliance API marks the start of an organization's recorded history in the Activity Feed. Nothing that happened before that moment is backfilled. Access Transparency events follow a different rule: for an organization enrolled in Access Transparency, they are recorded even while the Compliance API is off, so some of them can predate first enablement. Recorded activities are retained for 6 years.